**Killed my background subagents, and now Claude ignores artifact comments**

*I used the shortcut to stop all my subagents in Claude Code. Since then there have been no automatic replies on any of my artifacts, even after I asked Claude to start again. Related?*

Yes. Pressing `Ctrl+X Ctrl+K` twice within 3 seconds stops every running background subagent, and it has a second effect: Claude stops replying to comments on every artifact, the pages Claude Code publishes to claude.ai. That stop holds for the rest of the session, and asking Claude to resume replies won't reverse it.

To pause replies without that permanence, press Ctrl+C once at an idle, empty prompt; they come back after your next message. Automatic comment replies exist in Claude Code v2.1.228 and later.